**Design note: what an advisor tool call needs and what it leaves behind**

This note describes a coding agent built on the Claude Messages API with the advisor tool. Most of the agent's turns are mechanical, so a faster executor model handles them, and it consults a higher-intelligence advisor model when it needs a plan.

**What goes in.** The agent calls `/v1/messages` with an advisor tool of type `advisor_20260301` in `tools`, naming the advisor model. The feature is in beta, so each such request must carry this beta header value:

```
advisor-tool-2026-03-01
```

A beta header is how Claude Platform gives access to experimental features and new model capabilities ahead of their arrival in the standard API. The tool type and the header are different identifiers, and the request needs both.

**What happens in between.** The executor emits a `server_tool_use` block, and Anthropic runs the advisor model server-side. The advisor reads the transcript and returns guidance in an `advisor_tool_result`. The executor then continues with that advice.

**What comes out.** The advisor model's output reaches the application in the API response. Once that response is done, nothing from it is kept server-side, so the response is where the agent finds the advisor's output.

**Terms that apply.** For `/v1/messages` used with the `advisor` tool, zero data retention is available subject to restrictions on Covered Models, which are models such as Claude Opus 5.6 that require 30-day retention unless the organization qualifies for zero data retention. The tool is not HIPAA eligible.